A director of engineering must estimate how long it could take to swap the model in a live clinical feature and get it to every user. Elation Health offers one reference point. According to Anthropic's customer story, a small engineering group had Claude wired into internal builds in three days, using the company's existing chart-search and Clinical Insights infrastructure. Clinical Insights is the chart summary feature in Elation's primary care electronic health record, and it now runs exclusively on Claude Haiku 4.5. Elation then rolled the Claude-backed version out to 100% of users over roughly two weeks without disrupting clinician workflows. In several places, the team simplified prompts and removed workaround logic introduced for other model providers. The three-day figure covers internal builds on infrastructure that already existed.